`agent_name` and `from_agent_name` are the fields that reveal an advisor consultation on a Claude Managed Agents (beta) event stream, each holding the reserved value `anthropic.advisor`. Thread lifecycle events use `agent_name` (`agentName` in Java and PHP, `AgentName` in C# and Go). The `agent.thread_message_received` event that delivers the advisor model's guidance uses `from_agent_name` (`fromAgentName` in Java and PHP, `FromAgentName` in C# and Go). Watching for `agent.tool_use` won't help, because consultations emit no such events. Amazon Bedrock has no advisor models.